**Q: I've copied my Client ID and Client Secret out of the Zoom Marketplace. Is that everything my chatbot needs?**

Not yet. The Zoom Chatbot API, which sends Team Chat messages under a bot's identity, uses three more credentials, according to the Zoom plugin's `build-zoom-team-chat-app` skill. All three are found inside your app in the Zoom Marketplace. The Account ID is under App Credentials → Development, the same place as the Client ID and Client Secret. The Bot JID is under Features → Chatbot → Bot Credentials. The Secret Token is under Features → Team Chat Subscriptions. In the skill's chatbot example, the Bot JID is passed in the message body as `robot_jid: process.env.ZOOM_BOT_JID`.